**Q: In the TRES settings skill's categories, what falls under Cost Basis, Commit Pipeline, Internal Transfers, Pricing and ERP Integration?**

The tres-settings-management skill in the TRES Finance plugin for Claude Code describes those five categories as follows. Cost Basis controls how gains and losses are calculated (FIFO, LIFO, etc.), whether that happens per wallet or org-wide, and impairment. Commit Pipeline controls the automatic data processing schedule, priority, stuck detection and sync hours.

Internal Transfers governs how transfers between the org's own wallets are detected and matched. Pricing covers where asset prices come from, stablecoin pegging and swap alignment. ERP Integration determines how data syncs to accounting systems, with NetSuite, Xero and QuickBooks named. These are five of the ten categories that the skill has Claude offer when a settings request is vague.